No separate set of tools is needed for an agent to work on memories in a self-hosted Claude Managed Agents sandbox (beta). After claiming a work item for a session with memory stores, the worker downloads every store and lets the working directory's file tools reach it. The session's system prompt describes the location, which matches what a cloud session would use, for instance `/mnt/memory/user-preferences/` for "User Preferences". That directory under `/mnt/memory/` is the store's `mount_path`, written `mountPath` in Java and PHP and `MountPath` in C# and Go.